No message appears when the Anthropic Terraform provider uses a leftover environment variable instead of your Claude API profile. If a job or shell exports `ANTHROPIC_AUTH_TOKEN` or `ANTHROPIC_API_KEY`, that value is chosen silently, which is why either variable should be taken out. To make a configuration immune to such variables, name the profile in the provider block itself with the `profile` argument; the block then ignores all other credentials in the environment and uses that one profile every time.